Ingrid, a site reliability engineer, set up an agent with only `{"type": "agent_toolset_20260401"}` in its `tools` array. She now wants to see whether those tools are switched on and what permission rule applies to them.

The Create Agent response (`POST /v1/agents`, Claude API Managed Agents beta, header `anthropic-beta: managed-agents-2026-04-01`) returns the toolset in expanded form. It has a `configs` array of per-tool configurations and a `default_config`, the resolved default configuration for agent tools. Anthropic's sample looks like this:

```json
{
  "configs": [],
  "default_config": {
    "enabled": true,
    "permission_policy": {"type": "always_ask"}
  },
  "type": "agent_toolset_20260401"
}
```

Here `configs` is empty, the tools are enabled, and the permission policy is `always_ask`. Ingrid reads `default_config` in her own response to learn the values resolved for her agent.